Whether a document carries the work-product header depends on what it is. Drafting notes, the signatory tracker and the analysis count as work product, so the header is prepended to them. The consent as circulated goes without it, because an executed written consent is a corporate record and not privileged. The header's wording varies with the user's role and is taken from `## Outputs` in the plugin's CLAUDE.md. This rule is set by the `/written-consent` skill in Anthropic's claude-for-legal corporate-legal plugin, whose templates mark the spot with a placeholder:

```
[WORK-PRODUCT HEADER — per plugin config ## Outputs — differs by role; see `## Who's using this`]
```